The Tavily plugin for Claude Code offers both web search and content extraction, according to its listing in the Claude marketplace. Its searches return LLM-optimized results, where LLM stands for large language model. Its extraction takes URLs and pulls clean content from them. The listing specifies that extraction also covers JavaScript-rendered pages, meaning pages whose content is produced by JavaScript.